A museum's audio-guide backend, written in Java, uploads exhibit notes for Claude. Notes for visiting exhibitions get a limited lifetime, while notes for the permanent collection get none. A developer building a status page needs to tell the two apart and is tempted to check the date for null.

The Anthropic Java SDK expresses this differently. An upload to the Claude Files API returns a `FileMetadata` object, and its `expiresAt()` method returns an `Optional`. For a file with no expiry the `Optional` is empty; an expiry is given at upload with `expiresInSeconds`. The status page therefore tests for presence:

```java
FileMetadata meta = client.files().upload(
    FileUploadParams.builder()
        .file(Paths.get("/path/to/doc.pdf"))
        .build());
boolean expires = meta.expiresAt().isPresent();  // false: no expiry was set
```

This uses `client.files()` with no beta header, which requires SDK 2.56.0 or later.